**Q: What NetworkPolicy keeps Claude Code self-hosted runner pods talking only to the Agent Proxy?**

For the self-hosted Agent Proxy (public beta), save this policy as `runner-egress.yaml`:

```yaml
apiVersion: networking.k8s.io/v1
kind: NetworkPolicy
metadata:
  name: claude-runner-egress
  namespace: claude-runners
spec:
  podSelector:
    matchLabels:
      egress: agent-proxy
  policyTypes: [Ingress, Egress]
  ingress:
    - from:
        - namespaceSelector:
            matchLabels:
              kubernetes.io/metadata.name: <monitoring-namespace>
      ports:
        - port: 8080
          protocol: TCP
  egress:
    - to:
        - ipBlock:
            cidr: <proxy-ip>/32
      ports:
        - port: 8443
          protocol: TCP
```

Then run `kubectl apply -f runner-egress.yaml` from a shell with access to the cluster. Pods labeled `egress: agent-proxy` can then reach only the proxy on TCP 8443, and they accept only monitoring traffic on TCP 8080, the health port. This holds when your network plugin enforces ingress and egress policies, including over IPv6, and no other policy allows these pods more.